Marcus builds reports on his organization's Claude activity. His script sorts every entry into "person" or "server", and a new batch fits neither bucket: the entries have no email address and no API key ID.

In the Compliance API's `GET /v1/compliance/activities` feed, the `actor` object says who or what performed each activity, and these entries have the actor type `attested_device_actor`. It stands for an attested mobile device authenticated via Apple App Attest. The object carries two string fields, `external_client_id` and `kid_hash`. It may also include `ip_address` and `user_agent`, both optional and nullable.

Marcus adds a third bucket called "attested device" and fills its columns from `external_client_id` and `kid_hash`. He does this sorting in his own script, because the endpoint's `actor_ids[]` filter currently supports only `user_...` IDs.